**Someone told me the Bedrock version of Claude Managed Agents is the full product with AWS billing. So fast mode, dreams and outcomes are all in there?**

AWS does operate and bill it, but the feature set is smaller. Claude Managed Agents on Amazon Bedrock is in beta, and fast mode, dreams and session outcomes are all unavailable. Webhook notifications are unavailable too, so a design that relies on them needs rework.

Those four aren't the whole list. Credential vaults, dynamic workflows and GitHub repository resources are also missing on Amazon Bedrock. The other Claude Managed Agents guides describe the Claude API, so check a feature before you depend on it. AWS's "Claude Managed Agents preview availability and limitations" page covers more differences from the Anthropic-hosted service.